**Q: Our triage agent keeps rating harmless bugs as critical. What's going on, and how do we fix it?**

Insufficient context is the cause given in Anthropic's guide to working with Claude Opus, "Using LLMs to secure source code." Models may not know which inputs an attacker controls: a SQL injection is critical via an unauthenticated request but a non-issue via an admin-only config file. They may also miss compensating controls not visible in source code, such as an upstream web application firewall (WAF) or authentication.

The fix is to provide a threat model during triage, stating which vulnerability types you do and don't care about. Clarifying "we trust authenticated clients" can simplify or remove a whole class of criticals. One team curbed overconfidence by giving the triage agent the same threat model the discovery agent gets.